**Create with Claude** includes a round of follow-up questions. After you describe the plugin you want in claude.ai or the Claude desktop app, Claude asks for more detail, and you answer before saving the plugin, which is a package of skills, commands, and connectors. One example is which of your connectors the plugin should use. The answers are not permanent, because you can change any of these choices later.